Two teammates find that the same plugins are broken in Claude Code, but only one sees a reason. Wen's older build just lists them as failed to load. Dara runs `claude plugin list` and gets, for each affected plugin, a message beginning:

```text
Claude Code refuses the marketplace name "anthropic-plugins-v2"
```

The registered marketplace's name imitates an official Anthropic one. In that case, `claude plugin list` and the **Errors** tab in `/plugin` report each affected plugin this way, and the marketplace's own error reads:

```text
Claude Code refuses this marketplace's name: it looks like one of Anthropic's own
```

Wen's view is explained by version: before v2.1.282, `claude plugin list` and `/plugin` reported such plugins as failed to load without naming the marketplace's name as the cause. After `claude update` brings Wen to a current build, the cause is named.